Package export, artifact download, and import are three flows that the TDengine IDMP Plugin for Claude tells apart through its import/export skill. Seeing which root elements can be exported, looking over the records of imports and exports, and downloading artifacts are further uses of it. The plugin's marketplace listing gives this skill the name `idmp-data`.